**Q: Our company reaches Claude through a cloud provider. What's the rollout process for getting my team onto Claude Code that way?**

Claude Code supports teams on Amazon Bedrock, Google Cloud's Agent Platform, and Microsoft Foundry, and the outline is the same for all three. As the administrator, start by completing the Claude Code setup for the provider you use. Next, give your users the environment variables for that provider, along with instructions for generating their cloud credentials. Finally, have them install Claude Code. Users set the required environment variables before running `claude`. For Bedrock and Agent Platform, they can also select **3rd-party platform** at the login prompt, which launches an interactive setup wizard.